**Questions and answers: Managed Agents features in the Anthropic CLI**

*When did the Anthropic CLI (`ant`) start supporting session budgets?*
Support arrived in version 1.22.0, released on 2026-08-06.

*What else was in 1.22.0?*
Three more features came with it: the advisor tool, pinned inference location, and skills auto-loading from GitHub.

*Can a dream write back to the memory store it was given?*
Yes. A dream works from an input memory store, and version 1.23.0 (2026-08-13) added `output_behavior` to dream creation. The setting offers two outcomes. One creates a new memory store, and the other updates the input store in place.

*Which outcome should I choose?*
Choose a new store when you want the result in a store separate from the input. Choose the in-place update when the input store itself should change.

*Which release do I need for workflows or for multiagent configuration?*
Both were added for Managed Agents in version 1.40.0, released on 2026-10-09.

*Is there a way to narrow threads by their status?*
Thread status filtering was the third Managed Agents addition in 1.40.0.

*Where does `execution_identity` belong, and when did it appear?*
It belongs to Managed Agents agents. Version 1.41.0 added it on 2026-10-14, five days after the workflows release.

*What single version covers everything on this page?*
Version 1.41.0 is the earliest release that follows all four sets of additions: 1.22.0, 1.23.0, 1.40.0 and 1.41.0 itself.